Errors or all-zero figures from a funding summary call are a signal to switch tools when building a deal flow slide. The fallback is `get_rounds_of_funding_from_identifiers`, because `get_funding_summary_from_identifiers` is considered less reliable and must never be the only data source relied on. That ranking of the two S&P Global tools is set out in the error handling guidance of funding-digest, a skill in the partner-built S&P Global plugin found in anthropics/financial-services.